The Meta-Framework (Skill 9) of the scientific-problem-selection skill in Anthropic's Bio-Research plugin names two red flags from impact assessment. In that step, Skill 3, the researcher selects an optimization function and scores the project on both axes. A LOW score on both axes means returning to Skill 1, the ideation step, to find a higher-impact angle. An optimization function mismatch also means returning to Skill 1, in this case to reframe the problem.